**Can `httpx` and `httpx2` coexist in one module? A worker of ours fetches weather data with `httpx` and then calls Claude through the `anthropic` Python SDK 1.x.**

Yes, and importing both is the right approach for a mixed module. SDK 1.x expects objects from `httpx2`, the maintained fork of `httpx`, so switch only the ones bound for the SDK. The weather code keeps using `httpx`.

```python
import httpx
import httpx2
from anthropic import Anthropic

weather = httpx.Client()
client = Anthropic(timeout=httpx2.Timeout(60.0, connect=5.0))
```

Because the weather calls still need it, `httpx` stays in your declared dependencies. That entry is justified only while something other than the SDK uses it, so remove it if the weather code goes away. Declare `httpx2` too, since the module imports it directly.